**I always assumed Claude Code was picked up only by programmers when it came out. Is that right?**

No. Anthropic has said that when it released Claude Code in 2025, it was surprised by how many non-technical users started playing around with it. Some of them had never opened a terminal before, yet they used Claude Code to create agents that organized folders, deduplicated files and wrote spreadsheet formulas. Anthropic recounted this in its article "How people are using Claude Cowork," where it also noted that other people still found the terminal slightly intimidating. It built Claude Cowork to offer the same agentic capabilities through Claude's chat interface.